A museum's collections tool shows curators a banner saying when their working files will be deleted. The developer fills it from a timestamp in Claude's response, and curators are alarmed that the date is always so close.

The banner uses the wrong value. When Claude runs code with the code execution tool, the response carries a top-level `container` object holding `id` and `expires_at`. That `expires_at` timestamp is a shorter, rolling value, and it doesn't report the container's real limit, which is 30 days after creation.

For an accurate banner, the app records when it first received a given container `id` and counts 30 days from there. Inside that window, a request that passes the ID in the `container` parameter restores the container, even one checkpointed after about 5 idle minutes. Past the window, such a request returns an error.